**SDK tool runner compared with manual tool handling**

The SDK tool runner executes Claude's tool calls automatically. It manages the `tool_use` loop, which is the cycle of running a requested tool and sending back its result, and it also formats those results and performs retries. For most use cases on the Claude Messages API it is the better choice, since it needs much less code than handling tools by hand. It has one stated limit: async tools, whose calls can still be running after a response ends, are not supported and need a dedicated loop.